**Asking a weather question with tools through MCP sampling**

Suppose an MCP server wants the client's language model to handle a question about the weather in two cities, with a `get_weather` tool on offer and a limit of 1000 tokens. It puts the question in `messages`, the tool in `tools` and the limit in `maxTokens`. It may also add an object holding a `mode`, named `toolChoice`, or leave that out.

```json
"params": {
  "messages": [{"role": "user", "content": {"type": "text", "text": "What's the weather like in Paris and London?"}}],
  "tools": [{"name": "get_weather", "description": "Get current weather for a city", "inputSchema": {"type": "object", "properties": {"city": {"type": "string", "description": "City name"}}, "required": ["city"]}}],
  "toolChoice": {"mode": "auto"},
  "maxTokens": 1000
}
```

These params belong to the method `sampling/createMessage` and require a client with `sampling.tools`. New implementations SHOULD NOT adopt sampling, deprecated in protocol version `2026-07-28`.